**I'm new to our team's Claude API account and was asked to pull a PDF or copy of last month's bill. Where in the Console do I get it?**

First check your role, because invoices in the Console are available to users with the Admin or Billing role. With one of those roles:

1. Log in to the Console.
2. Find the Invoice history section.
3. Click "Download" to save the invoice directly, or click "View" to open it in a new Stripe tab and download it from there.

Both buttons get you a copy, and "View" lets you look at the invoice in Stripe first. If you hold neither role, ask a teammate who is an Admin or Billing user to fetch it.